**`AADSTS7000218` during brokered sign-in**

The error `AADSTS7000218` during brokered silent token acquisition is what Claude Desktop on 3P users hit when the local Microsoft 365 connector's Entra app does not permit public client flows. The fix is in the app's **Authentication** page: on the **Settings** tab, under **Web and SPA settings** (**Advanced settings** in older portal versions), switch **Allow public client flows** to **Yes** and save. Pair it with a Conditional Access policy against device-code phishing that blocks the device-code flow for All resources in the tenant, not just this app.